**Can I line up Anthropic's DeepResearch Bench II scores with the leaderboard?**

My plan is to paste Anthropic's figures for Claude Opus 5.5 and Claude Sonnet 5.5 into a spreadsheet beside the benchmark's leaderboard entries. Same benchmark, so same scale, right?

No, leave them out of that ranking: Anthropic's DeepResearch Bench II scores are not comparable with the leaderboard. The grading model differs. Anthropic followed the benchmark's rubric protocol but had Claude Opus 4.6 act as judge, whereas the original benchmark uses another judge, and a judge built by Anthropic may lean toward the house style. The task set is smaller too: a 50-task subset of the 132 tasks, with the main scores averaged over the 44 that every setting answered and the judge graded in full.